A research pharmacist reviewing a draft protocol notices that it describes dangers only to the people who enroll. Her staff will handle the product, and participants go home to their families.

The NIH/FDA protocol template in the clinical-trial-protocol skill, found in Anthropic's anthropics/healthcare GitHub repository, covers this gap. It says Section 8.3, Adverse Events and Serious Adverse Events, should be tailored when a study involves risks to individuals other than research participants. Its examples are household or intimate contacts, communities, study clinicians, pharmacists and interventionists.

A neighboring item on the same list concerns required reports. Section 8.3 should also be tailored when the study population or the study design characteristics make reporting of certain events mandatory, with suspected child abuse and substance abuse given as examples. The pharmacist can ask the authors to check both items against their study.